Many employees at Cox Communications were already building their own agents on other platforms, and according to Head of AI Eric Pace they rebuilt those workflows once they learned the company offered another tool. That tool was Claude Code. Cox had put it first in its sequence: "We did an enterprise rollout of Claude Code before we ever gave anyone access to Chat or Cowork," Pace told Anthropic.